To stop a single design system from reaching everyone in the organization when it moves from standalone Claude Design to Claude, act before the move, in the standalone version. Done in time, the step limits the design system to its owner and anyone added by name; done afterward, it has no effect in Claude. The step is switching off "Published," which should stay on for the organization's default design system.